Video renders at Noor's studio take a long time, and her Claude-based assistant starts them through a tool she wrote. She wants to pass along progress and then the final link, all attached to the original request. In the Claude API's beta Messages endpoint, a `tool_result` block with `status: "running"` keeps the tool call open, so later `user` messages can send more results for it. Three conditions hold. The call must be to a custom tool that the request defines. The model must have made the call directly, not from code execution. The request must also declare the `wait_20261101` tool. A later result with `completed` or `failed` ends the call, and `status` cannot be sent together with `is_error`.

```json
{
  "type": "tool_result",
  "tool_use_id": "call_render_5",
  "status": "running",
  "content": "Render is 40% done."
}
```